**`forceLoginMethod` in Claude Code managed settings**

`forceLoginMethod` is a required key in the managed settings that connect Claude Code to Claude for Government (early access, version 2.1.336 or later). With the value `"gateway"`, it replaces Claude Code's sign-in choices with one screen, titled **Cloud gateway**. The address that screen connects to comes from a separate required key, `forceLoginGatewayUrl`. This excerpt shows the key alone:

```json
"forceLoginMethod": "gateway"
```